Launch day is close for a veterinary clinic chain whose appointment agents will reach a scheduling MCP server. The identity administrator has configured Keycloak and would like to switch everything on, trusting that the settings are right.

A check comes first. The agents run in a self-hosted Claude Managed Agents deployment, which signs workload authorization grants, and Keycloak is the authorization server that accepts them. Keycloak doesn't check `typ`, `agent_id`, or `resource`, so the realm's setup makes up for those checks. Before use, run the tests for accepting grants, and include the tests that belong to the deployment's operator.

One of the operator's tests adds a scope. Against a Keycloak realm, the scope to add is `roles`, and the required result is `invalid_scope`. Any other result is a failed test, which means fixing that check and repeating every test.